**Finding out why members can't use Claude in Claude for Government**

An organization owner whose users cannot use Claude needs a list of what is missing and where to fix each gap. So does an owner who is preparing a brand-new organization. Claude for Government serves both needs with one screen in the organization admin portal, which lists the items still standing between members and Claude, along with the place each is resolved. That screen is called Readiness.